**Q:** I've worked with Zoom RTMS on meetings for a while and am now moving to Zoom Contact Center calls. Which stop codes should I learn for that?

**A:** Three values in the `RTMS_STOP_REASON` enum name Zoom Contact Center (ZCC) directly, according to the RTMS data types reference in the Zoom plugin for Claude (anthropics/knowledge-work-plugins). Value 21, `STOP_BC_CUSTOMER_DISCONNECTED`, means the Contact Center customer disconnected. Value 22, `STOP_BC_AGENT_DISCONNECTED`, means the Contact Center agent disconnected. Value 25, `STOP_BC_MANUAL_API_TRIGGERED`, means the ZCC Voice API triggered the stop. The last value in the enum is also worth handling: 26, `STOP_BC_STREAMING_NOT_SUPPORTED`, means the queue does not support streaming.